**Q: A service I inherited runs on Claude Sonnet 4, and its config lists `context-1m-2025-08-07`, `output-128k-2025-02-19`, and `token-efficient-tools-2025-02-19`. Keep or delete for Claude Sonnet 5.6?**

A: Delete all three. They are beta headers, and Claude Sonnet 5.6 doesn't need them. What to remove depends on the model that your Messages API code starts from:

| Beta header | Remove when migrating from |
| --- | --- |
| `context-1m-2025-08-07` | Claude Sonnet 4.5, Claude Sonnet 4, or Claude Haiku 4.5 |
| `output-128k-2025-02-19` | Claude Sonnet 4 |
| `token-efficient-tools-2025-02-19` | Claude Sonnet 4 |

Your service is on Claude Sonnet 4, so every row applies. Of these three headers, a project on Claude Sonnet 4.5 or Claude Haiku 4.5 has only the first one on its removal list.